Migration off `mcp-client-2025-04-04`, the deprecated header of Claude's beta MCP connector for remote Model Context Protocol (MCP) servers, makes two edits to a Messages API request body. Delete `tool_configuration` from the `mcp_servers` entry, and add an `mcp_toolset` object to `tools`. For a server whose tools were switched off, the result is:

```json
{
  "mcp_servers": [
    {
      "type": "url",
      "url": "https://mcp.example.com/sse",
      "name": "example-mcp",
      "authorization_token": "YOUR_TOKEN"
    }
  ],
  "tools": [
    {
      "type": "mcp_toolset",
      "mcp_server_name": "example-mcp",
      "default_config": {"enabled": false}
    }
  ]
}
```

The four remaining server fields keep their values. The beta header changes to `mcp-client-2025-11-20`.